A plant manager at a pump factory learns that a batch of bought-in castings failed inspection. She wants a single route from that finding to asking other vendors for a price, without starting a second project by hand.

Anthropic's Claude for Manufacturing plugin, in the GitHub repository anthropics/claude-plugins-official, has a skill for this called `supplier-escape-to-alternate-source`. It is the plugin's Chain 5, a cross-area chain that starts from a nonconformance traced to purchased material and runs through to an alternate-source RFQ (request for quotation). It links three skills in a fixed order:

`ncr-writeup` → `root-cause-capa` → `supplier-quote-request`

The first writes the nonconformance report and its containment. The second establishes root cause against the supplier, and the corrective action is recorded. The third builds the sourcing package, with a response format that makes the returned bids comparable.